**Thinking titles (beta header) and HIPAA**

Thinking titles are used in the Claude Messages API with `display: "titles"` on `/v1/messages` and the `thinking-display-titles-2026-12-01` beta header. They are eligible for zero data retention, under both Legacy ZDR and the beta Enterprise Frontier Safeguards ZDR, but they are not HIPAA eligible. When an organization with HIPAA readiness enabled sends that beta header, the API returns a 400 error.